Cache writes on Claude Opus 5.6 come in two durations with different prices: the 5-minute write is $5 per million tokens and the 1-hour write is $8 per million tokens. The third prompt caching charge, the cache read, is $0.20 per million tokens, or 5% of the model's $4 base input price. That read price is the one for `claude-opus-5-6`, and cache read prices differ from one Claude model to another.